# Self-test: customer-created keys for Enterprise Frontier Safeguards

These questions concern a company on Claude Platform whose customer creates an optional encryption key for Enterprise Frontier Safeguards (EFS). Assume that the customer's user profile ID is `uprof_011CZkZCu8hGbp5mYRQgUmz9`.

**1. The customer has an Anthropic organization of its own. Does its ID go on the key?**
No. The key uses the ID of the company's organization that carries customer traffic. The company's internal organization is also wrong. Take the UUID from the organization settings page in the Claude Console and drop the `org_` prefix.

**2. What value does `anthropic-efs-user-profile` hold in Google Cloud KMS?**
It holds `uprof_011czkzcu8hgbp5myrqgumz9`, all lowercase. The label sits alongside the organization label.

**3. And in Azure Key Vault?**
There it's a tag, added next to the organization tag, and the capitals stay: `uprof_011CZkZCu8hGbp5mYRQgUmz9`.

**4. How does an AWS KMS key carry the two IDs?**
They go in the key policy. The customer replaces the `StringEquals` block from Anthropic's AWS KMS guide with this one:

```json
"StringEquals": {
  "kms:EncryptionContext:anthropic:org_uuid": ["<ORGANIZATION_UUID>"],
  "kms:EncryptionContext:anthropic:user_profile_id": ["<USER_PROFILE_ID>"]
}
```

**5. Should that AWS key be restricted to the customer's workspace?**
No. The key must not be limited to specific workspaces.

**6. A customer replies with only a vault URI. What is missing?**
An Azure Key Vault reply has three parts, so the key name and tenant ID are still needed. The other clouds need one value each: the ARN for AWS KMS and the full resource name for Google Cloud KMS.